**Which credential reads the Claude Code managed settings configuration**

Reading an organization's Claude Code managed settings mode and RBAC Group order through the Claude API requires a particular kind of key. The request to `GET /v1/organizations/claude_code/managed_settings/configuration` is authenticated with an Admin API key at the organization level, and that key must hold the scope `read:claude_code_managed_settings`. This requirement applies to the Get Claude Code Managed Settings Configuration endpoint, part of a beta API that only Claude Enterprise organizations can access.